A data engineer switched on quicker replies in Claude Code weeks ago while working with another model. Now she has moved to Fable 5.2, and new sessions start at normal speed even though her user settings still contain this:

```json
{
  "fastMode": true
}
```

The `fastMode` key controls fast mode, which gives speed at a higher cost per token. Normally a saved `true` is enough for new sessions on a supported model to start with fast mode on. Fable 5.2 adds a condition: the saved value takes effect only if the person also ran `/fast` while using Fable 5.2. Her fix is to select Fable 5.2 and run `/fast` in that session so fast mode is turned on from there. After that, the saved `fastMode: true` counts for new Fable 5.2 sessions.